**Which feature fits a custom tool that takes minutes?**

A developer's custom tool needs several minutes per call, and the Claude API agent says nothing until it returns. The fix is to stop waiting for the tool before replying: answer Claude's call right away with a running result, meaning a result that marks the work as still in progress, then deliver the real output when the tool is done. This pattern is called async tools. Check two things before adopting it: the model has to support async tools, and certain features are limited or unavailable alongside it.